An empty `url` on a webhook creation record in the Claude Compliance API feed is expected and does not signal an error. The feed never stores where a webhook endpoint delivers, so the field is blank in every such record. Code that needs to tell endpoints apart should match on `webhook_endpoint_id`, which holds a tagged ID such as "wep_01HX...". The activity type with this always-empty field is `platform_webhook_endpoint_created`.